Seven kinds of tool can feed context into product management work through included MCP connections (links from a plugin to external tools). Team conversation arrives through chat, tickets and status through a project tracker, and existing documents through a knowledge base. The remaining four are design, product analytics, user feedback and meeting transcription. That set of seven categories belongs to the product-management plugin that Anthropic hosts in its knowledge-work-plugins GitHub repository.